`--permission-prompts none` was added in Claude Code 2.1.259 for unattended headless hosts. With it, anything that would prompt is denied automatically, while the active permission mode, including auto mode, keeps deciding. Version 2.1.259 also added `--json` to `claude plugin validate`, which produces a machine-readable validation report.